Session creation is the moment when MCP server credentials reach a Claude Managed Agents run. The agent definition lists its Model Context Protocol servers without any authentication, and the session supplies what is missing by attaching vaults that contain credentials for those server URLs. In the Python SDK's beta API the parameter is `vault_ids`; this example attaches two existing vaults:

```python
session = client.beta.sessions.create(
    agent=agent.id,
    environment_id=environment.id,
    async_tools={"type": "enabled"},
    vault_ids=[first_vault.id, second_vault.id],
)
```